**Q: We run our own monitoring stack. Since Claude Managed Agents is hosted by Anthropic, am I limited to what's inside the container, or can my own systems feed into it?**

Your own systems can take part. Besides the file system access, bash execution and web search that Claude has in its container, Claude Managed Agents supports custom tools, which live on your back end. Incident response shows the pattern. An alert fires from your monitoring stack, a custom tool on your back end receives the alert payload, and it sends that payload into a new session (an individual agent run) as a tool result. The agent in that session then has the alert to work from.